A release manager tries to stop Claude Code sessions from opening on the frozen release branch. His startup script prints a blocking decision, yet the session begins as usual.

He attached the script to `SessionStart`, one of three hook events that are context-only, along with `SubagentStart` and `PostModelSwitch`. None of them offers blocking or decision control. What they can do is hand Claude information through `hookSpecificOutput.additionalContext`, so his script can state the situation:

```json
{
  "hookSpecificOutput": {
    "hookEventName": "SessionStart",
    "additionalContext": "The current branch is frozen for release"
  }
}
```

`SessionStart` additionally accepts `initialUserMessage`, `watchPaths`, `sessionTitle` and `reloadSkills`. To actually prevent edits, he needs an event that can decide, such as `PreToolUse` with `permissionDecision` set to deny.